**Making a Claude Code script fail sooner by reducing retries**

A script that runs Claude Code waits through as many as 10 retries by default before an error appears. To see failures earlier, give a smaller number to `CLAUDE_CODE_MAX_RETRIES`:

```bash
export CLAUDE_CODE_MAX_RETRIES=3
```

Going upward, the count stops at 15. That ceiling is lifted on v2.1.199 or later if the retry watchdog variable `CLAUDE_CODE_RETRY_WATCHDOG` is set, and transient errors that aren't `429` or `529` capacity errors then default to 300 retries.